Three requests reached Gabriel, an IT director, in the same week. Security wanted to keep company data from leaving in prompts to Claude. The records team wanted conversations archived as they happen, in place of occasional manual copies. A department head wanted the company's own usage rules enforced.

All three match common uses of inference hooks, which is generally available on Claude Enterprise plans: data loss prevention, real-time transcript archival, and enforcing an organization's own policies. The mechanism is that Claude sends every prompt to a server the organization hosts before it starts generating a response, and the server checks the prompt against policy and answers allow or deny. One setup covers the whole organization, and an Owner or Primary Owner turns it on and manages it.